**Q: How many questions per skill area should I expect from Anthropic's interview-prep skill, and what kind?**

The interview-prep skill, part of the human-resources plugin in Anthropic's anthropics/knowledge-work-plugins repository, organizes its question bank by competency, an area such as communication or problem-solving that is defined for the role. For each competency, the bank provides:

- 2-3 behavioral questions, in the form "Tell me about a time..."
- 1-2 situational questions, in the form "How would you handle..."
- Follow-up probes

Behavioral and situational questions together come to between three and five per competency, with the follow-up probes in addition. The skill sets no number for the probes.